**I sent Claude Opus 5.6 the recommended note after a classifier refusal, and the next turn got refused too. Wasn't the note meant to fix that?**

The note has a narrower job. It's the `user` message text that tells the model a safety classifier stopped its response, asks it to assume the stop was right, and tells it not to produce the content again. In Anthropic's testing, it reduced how often Claude Opus 5.6 argued with a refusal.

Repeat refusals are a separate matter. A conversation that still contains the refused request can be refused again, note or no note, until you reset its context. Testing also showed a side effect: with the note, the model was more likely to leave other parts of the stopped request unfinished.